**Q: We run GitHub Enterprise Server and want Claude Desktop users on our 3P deployment to read repos without write tools. Is anything built in?**

Claude Desktop v1.25927.0 (2026-08-04) added a built-in GitHub connector to `managedMcpServers` for third-party (3P) deployments. Set `server` to `github` and supply the client ID of your own GitHub OAuth app, which must have the device flow enabled. Three subfields came with it:

- `host` points the connector at a GitHub Enterprise Server instance.
- `toolsets` chooses which toolsets load.
- `readOnly` offers read tools only.

For your case, use `host` and `readOnly` together. The connector can also be configured from the Setup window.